# Migration note: turning a Claude Code prompt hook into an agent hook

A prompt hook (`type: "prompt"`) decides with a single LLM call. That suffices while the hook's input data holds everything the decision needs. Once the question concerns the real state of the codebase, such as whether tests pass, an agent hook (`type: "agent"`) is the fitting type. It spawns a subagent that reads files, searches code and uses other tools before deciding. Agent hooks are experimental, so behavior and configuration may change, and command hooks remain preferred for production workflows.

**What stays.** The decision still uses the `"ok"` / `"reason"` format.

**What is new.** The subagent may take up to 50 tool-use turns.

**What to remove.** Drop any instruction to return `impossible`, since that field belongs to prompt hooks only. Drop `continueOnBlock` as well, because agent hooks have no such field.

**What changes on `ok: false`.** Claude Code treats the agent hook as it would a prompt hook with `continueOnBlock: true` on the same event. A prompt hook on `PreToolUse` or `PostToolUse` ends the turn by default, whereas after an agent hook's refusal on those events the turn continues.

A migrated `Stop` check looks like this:

```json
{"hooks": {"Stop": [{"hooks": [{"type": "agent", "prompt": "Verify that all unit tests pass. Run `npm test` and check the results. $ARGUMENTS", "timeout": 120}]}]}}
```

Here `$ARGUMENTS` places the hook's JSON input inside the prompt. Pair the hook with an allow rule such as `Bash(npm test *)` so that it is able to run the tests.